**I'm on `Anthropic` 13.0.0 for C#. I switched to `client.Beta.Models` like a colleague suggested, but `ModelListParams` still has no `Betas`. Why?**

Check your `using` directive. Two namespaces contain classes with identical names. In the Claude C# SDK for API version `2026-10-21`, the `ModelListParams` and `ModelRetrieveParams` classes in `Anthropic.Models.Models` have had `Betas` removed. The methods on `client.Beta.Models` expect the versions from `Anthropic.Models.Beta.Models`, which is where you set beta names.

```csharp
// Before
using Anthropic.Models.Models;

var page = await client.Models.List(new ModelListParams { Betas = [beta] });

// After
using Anthropic.Models.Beta.Models;

var page = await client.Beta.Models.List(new ModelListParams { Betas = [beta] });
```

So the migration takes two edits: the namespace import and the client path.